Blocking a navigation to an unlisted host is done by throwing, in the Anthropic TypeScript SDK's browser toolset for Claude (beta). Anthropic's example throws an error whose message names the URL:

```typescript
throw new ToolError(`blocked: ${url} is not on an allowed host`);
```

`ToolError` is imported from `@anthropic-ai/sdk/helpers/beta/toolsets`. The statement sits in a function with the signature `function urlPolicy(ctx: BetaURLContext, url: string): void`, which reaches the driver through `new MyBrowser(backend, { urlPolicy })`. Even with this URL policy, a clicked link or a redirect can take the browser to loopback or private addresses.